A university librarian gets a question from a professor: which websites does Claude contact when it uses the chemistry tools, and under what terms are those databases and programs offered? The librarian had started searching each database's homepage separately.

Claude shows this information on the plugin itself. Claude Science is made of plugins, and opening one displays the websites that it uses along with the terms for its databases and software.

To get there, the librarian opens the plugin in **Plugins** or **Customize**. Which of the two names appears depends on what the Claude sidebar shows, so the professor's screen may carry a different label than the librarian's. For the chemistry question, the one to open is the Small molecules plugin, which covers BindingDB, ChEBI, ChEMBL, PubChem, Rhea, and ZINC22.